**Signing out a member with the `managed` role**

A member whose role is `managed` can be signed out of Claude only by certain API keys and tokens. Using a different one produces a `403`, and the message in that response identifies the keys and tokens that would work. In the Claude API's Sign Out User endpoint, `POST /v1/organizations/users/{user_id}/sign_out`, which Claude Enterprise organizations can use in beta, this refusal has the error code `cannot_sign_out_managed_member`.